**When Claude overlooks your connected Google content**

A user on a paid Claude plan (Pro, Max, Team, or Enterprise) may have the Google integrations switched on and still find that Claude's investigation leaves out their internal documentation. The remedy is to tell Claude where to look, using the pattern "Pull relevant context from [relevant internal knowledge source]" with a source such as Gmail filled in. This prompt steers Research, the Claude feature that searches both the web and connected internal context and that needs web search enabled.